In the first prototype of a log-analysis agent, every container that ran agent commands received the same credential as an environment variable, so any command could print it. The developer wants per-session containers on the company's own Kubernetes cluster without handing that secret to each one.

Anthropic publishes a Helm chart for Claude Managed Agents (beta) named `cma-sandboxes`, together with its images. It runs one sandbox per session on a cluster that you own. A component called the dispatcher polls the work queue of your Managed Agents environment and gives each session a dedicated pod.

Only the dispatcher holds the environment key. The session pods, where the agent's commands execute, don't have it. The key reaches the cluster through a Secret that you create in the chart's namespace before installing, alongside the environment ID. The chart works on GKE, Amazon EKS, and other clusters.